A developer who wants smaller requests in a long Claude conversation, but prefers direct control over an SDK helper, can manage the server-side conversation by hand. Two things must accompany every request in it: the beta name `message-threads-2026-08-12` and a `thread` object. In an SDK the beta name belongs in the `betas` parameter of the ordinary create call (`client.beta.messages.create` in Python), while a cURL request passes it as the `anthropic-beta` header. The feature behind this is message threads, in beta on the Messages API.